**The Claude Cookbook's F1 grader prompt**

The F1 grader prompt in the Claude Cookbook's agentic search harness tells a judge model (`claude-opus-4-6`) to evaluate an answer. It passes the question, the correct answer with its type, and the response in XML tags, states that wording need not match exactly, and demands a reply in an exact XML format:

```
Your task is to evaluate whether a given response arrived at the correct answer.
Question: <question>{question}</question>
Correct answer (type: {answer_type}): <correct_answer>{answer}</correct_answer>
Response to evaluate: <response>{response}</response>
For each expected answer item, indicate whether it appears in the response.
Then list any answers in the response that are NOT in the correct-answer list.
Wording does not need to match exactly.
Reply in this exact XML format:
<evaluation>
<explanation>one sentence</explanation>
<correctness_details>
<item answer="expected_item_1" correct="true|false"/>
</correctness_details>
<excessive_answers>
<item>extra_item_if_any</item>
</excessive_answers>
</evaluation>
```